Writing `ex*.com` or `*.example.com` in a Claude API web tool's filter list gets the request rejected when it is sent, with a 400 `invalid_request_error`, because an asterisk is never allowed inside the domain. After the domain it is fine, as in `example.com/*` or `example.com/*/articles`. A URL pasted from a browser also needs trimming, since entries should carry no `http://` or `https://` prefix. These rules govern both `allowed_domains` and `blocked_domains`, the domain filter fields of web search and web fetch.